A general counsel who has just inherited a dozen disputes wants every new case opened the same way, so that one can be compared with another. The `/matter-intake` skill in the litigation-legal plugin, part of Anthropic's GitHub repository anthropics/claude-for-legal, runs one uniform intake for each new matter so the portfolio stays comparable.

The intake begins with identification and the conflicts check. Steps 3 to 10 follow in this order:

- Step 3: source (how the matter arrived)
- Step 4: risk triage
- Step 5: materiality
- Step 6: outside counsel
- Step 7: internal owners
- Step 8: legal hold
- Step 9: key dates
- Step 10: initial posture

The answers go into a narrative file, `matter.md`, a seeded `history.md`, and a structured row in `_log.yaml`. Like every output of the plugin, they are drafts for attorney review.